**The eval that comes before latency optimization**

An eval, a scored set of test tasks, is the first step in the Claude Cookbook's latency optimization notebook. The advice is to build a robust one before applying any latency lever to a Claude agent, so that it shows how each lever changes overall performance; several levers trade capability or cost for speed. The notebook's own eval scores its 154 tasks on accuracy, time to first token (TTFT), time to last token (TTLT) and cost per task.